Takedown matters that fall under the EU DSA, the UK OSA, the India IT Rules or another non-US regime lie outside the DMCA, whose §512 is US federal law. When such a regime applies, Claude is instructed to flag the matter and route it elsewhere. That instruction comes from the ip-legal plugin's takedown skill, `/ip-legal:takedown`, in Anthropic's claude-for-legal repository, which lists handling non-US regimes among the things it does not do.